**Q: How does the Zoom plugin's virtual microphone sample get a WAV file into the meeting? I keep wondering what happens to the file header.**

The header is skipped. The Windows Meeting SDK example in the Zoom plugin of anthropics/knowledge-work-plugins opens the WAV file in binary mode and jumps past the 44-byte header of a standard WAV with `file.seekg(44, std::ios::beg)`. It then reads chunks into a buffer and passes each to the stored `IZoomSDKAudioRawDataSender`:

```cpp
SDKError err = audio_sender_->send(
    buffer.data(), 
    bytesRead, 
    sampleRate,
    ZoomSDKAudioChannel_Mono  // or ZoomSDKAudioChannel_Stereo
);
```

The last argument selects mono or stereo. One warning comes with this code: the audio parameters you pass must match your WAV file.